**`TokenVerifier` and `verify_token` in the MCP Python SDK**

`TokenVerifier` is the class that a Model Context Protocol (MCP) server subclasses in the Python SDK to validate bearer tokens. The subclass implements one async method, `verify_token`, which receives the token as a string. For a valid token the method returns an `AccessToken`. Returning `None` rejects the token, and the SDK answers the client with a `401` challenge.

```python
from mcp.server.auth.provider import AccessToken, TokenVerifier


class JWTTokenVerifier(TokenVerifier):
    async def verify_token(self, token: str) -> AccessToken | None:
        ...  # AccessToken if valid, None if not
```